Errors started appearing in a veterinary clinic's appointment-reminder writer minutes after a contractor edited a config value to point at a newer Claude model. He had touched only the model ID and expected everything else to keep working.

Changing only the model ID can cause errors on the Claude API. A newer model should be tested before the switch, in five steps:

1. Check whether the model has data retention requirements. Some do, such as Claude Fable 5.2.
2. Work through that model's migration guide.
3. Audit the existing prompts against the new model.
4. Sweep effort, the setting for how much the model thinks, calls tools and self-verifies. The default level and the thinking done at each level can differ.
5. Compare its score and cost per completed task with the current model's.

The contractor reverts the config, runs these steps on real reminder requests, and switches only afterward.